The moment Claude moves from reasoning to answering can be detected in a stream. A console app built on the Claude API TypeScript SDK might log `[Thinking...]` when a block of type `"thinking"` opens and `[Response:]` when a block of type `"text"` opens. The block type is found in `event.content_block.type`, on the event named `content_block_start`.

```typescript
// stream is the result of client.messages.stream(...)
for await (const event of stream) {
  switch (event.type) {
    case "content_block_start":
      if (event.content_block.type === "thinking") console.log("\n[Thinking...]");
      if (event.content_block.type === "text") console.log("\n[Response:]");
      break;
  }
}
```